**Getting resource update notifications in stateless MCP**

To hear when particular resources change, a Model Context Protocol client lists their URIs while opening a `subscriptions/listen` channel. The list goes in the request's `notifications` param, in this field:

```ts
resourceSubscriptions?: string[];
```

For every matching resource, the server then delivers `notifications/resources/updated` on that listen stream. This arrangement from SEP-2575 (created 2025-06-18) takes the place of two older methods that obliged servers to keep a memory of each client's subscribed resources: `resources/subscribe` and `resources/unsubscribe`. The SEP reflects the design as accepted, and any later change is documented in the current specification.